`.claude/code-review/eval/` is the folder where Claude Code's `/eval-builder` command (public beta) keeps a test set, the list of past pull requests that `/code-review` is run on. Saving comes after a manual check. Confirm that each pull request did introduce its bug and that the description is right, then tell Claude to save the set there. Commit the folder to share the test set with your team.